While testing a tide-and-mooring assistant for a marina, a developer has the agent print the variable that should hold a weather service's key. The value on screen looks nothing like the key that was stored.

That is the intended behavior of a vault `environment_variable` credential in Claude Managed Agents. The agent's shell sees only an opaque placeholder, and the real secret is substituted at egress, as the call leaves the environment. These credentials are for cloud environments and are not yet supported in self-hosted sandboxes.

One case can break the arrangement: a client that validates the credential's format locally may reject the placeholder. If the weather service's client does so, the alternative is a host-side custom tool. The developer declares the tool on the agent, and the marina's own process runs each allowed `agent.custom_tool_use` with the real key and replies with `user.custom_tool_result`.